Either a passing review or an exhausted round count can end a revision loop in Claude Managed Agents (beta). Such a loop is possible because an agent-written program can look at an agent's result, pick its next step accordingly, and do work over again, for instance by sending a draft back for another revision. The program with this ability is a workflow, and the repeating and choosing take place inside a phase, a named stage of the workflow run.